Some tasks call for Claude to check with you often, while others can run with fewer interruptions. In the unified Claude experience (chat and Cowork together), you adjust this from the message box. Phone users on iOS or Android tap **+**, then choose **Permission**, looking under **More** if it isn't visible at first. People on the web or desktop click the **Manual** or **Auto** label at the bottom of the message box. The setting being changed in both cases is called **Permission mode**.